Before approving a new add-on for her team's AI tools, a CAD administrator at a furniture manufacturer asks one practical question: can this thing change anything, or can it only look things up?

For the Autodesk Product Help MCP Server, the server behind the Autodesk Product Help plugin on the Claude marketplace, the listing answers directly. It describes the server as "a secure, read-only interface". Read-only means that the AI tool fetches information and does not write or alter it. The listing names three things the interface allows AI tools to do with trusted Autodesk help content: search it, navigate it, and retrieve it. All three are ways of finding and reading help material, so the administrator can record the plugin as a lookup connection, noting that "secure" and "read-only" are the listing's description.